**Moved my Claude Code session to another directory with `/cd`. Whose env vars am I running with now?**

A layered combination of both directories, provided you're on Claude Code v2.1.246 or later. After `/cd` moves the session, Claude Code applies the `env` values from the new directory's project settings (`.claude/settings.json`) and local settings (`.claude/settings.local.json`) on top of the values from the previous directory. The `env` key is where a settings file lists environment variables for sessions and the subprocesses they start.

The old directory's values are the base layer, so don't expect `/cd` to clear them. The usual limit still holds in the new directory: project and local settings can't set variables that a checked-out repository shouldn't control.